**Reviewing async tool code: the assistant message is appended at the very bottom of the loop. Shouldn't it be saved the moment it arrives?**

The late placement is deliberate in Anthropic's Python tutorial for async tools on the Claude Messages API. A response with tool calls may include a `wait` call that the loop holds, meaning it leaves the call unanswered while background work runs. Storage happens after the hold is over and every call has a result:

```python
add_response(response.content)
add_results([*first_results, *late_results])
```

`add_response` appends the assistant message, and `add_results` writes the `tool_result` blocks into a `user` message. `first_results` answers this response's calls, and `late_results` holds finished background work. If an error strikes during the hold, neither line has run, so `messages` contains no unanswered call.